**AWS, Vertex and Bedrock Mantle updates in the Anthropic PHP SDK**

The AWS client for Claude Platform on AWS joined the Anthropic PHP SDK in version 0.21.0 (2026-05-11). Vertex received its EU region in version 0.14.0 (2026-04-10). Version 0.15.0 (2026-04-14) made two changes: the Bedrock Mantle client started using an auth header, and upload methods were enabled on the client.